**Keeping a copy while switching assistants**

Tomás, a freelance translator, is moving to Claude from another AI service. He wants a file of his own that holds his terminology preferences and client style notes, and he wonders whether the export wording must be used unchanged.

Claude's memory import, on the web and in Claude Desktop, provides a recommended export prompt that asks the other service to list every memory it has stored. The wording is adjustable: the prompt can be customized to exclude any sensitive information before anything is imported into Claude. For the file, Tomás can ask his current service to export the memory as a Markdown file and save it for his records. This works only if that service supports generating files. Memory imports are experimental, and Claude may not always incorporate imported memories successfully.